Monday morning, a product manager named Claire finds that no session will start in Claude Desktop, which runs on her company's provider. The `claude` command in her terminal is fully up to date. Over the weekend, IT deployed a version floor for Claude Code to every computer.

That floor is the managed setting `requiredMinimumVersion`, which blocks Claude Code versions earlier than the one named. Updating the terminal command doesn't help Claire, because Claude Desktop runs its own copy of Claude Code, and that copy updates only when Claude Desktop does. As long as it is older than the minimum, none of Claude Desktop's sessions start. For this reason, administrators shouldn't set `requiredMinimumVersion` on a computer that also runs Claude Desktop on the organization's provider, and IT should take the key off Claire's machine.